**Side by side: who can use keep-alive requests on Claude, and who should not bother**

A keep-alive request refreshes Claude's 5-minute prompt cache during a pause and costs little more than one cache read. Three things decide whether it belongs in a workload.

**The model's read price.**

| Model | Cache read, as a multiple of input price |
| --- | --- |
| Claude Fable 5.1, Claude Fable 5.2 | 0.025x |
| Claude Opus 5.5, Claude Sonnet 5.5 | 0.05x |
| Claude Haiku 5.5 | 0.1x (standard) |

Relative to input, a refresh on Haiku 5.5 is twice as costly by list prices as on Opus 5.5 or Sonnet 5.5, so Haiku 5.5 uses the any-model duration rules. The mechanism itself works there: a `max_tokens: 0` request refreshed an existing entry on Haiku 5.5, as it did on Fable 5.1, Opus 5.5 and Sonnet 5.5. Anthropic's cost figures for Opus 5.5 and Sonnet 5.5 were gathered with `max_tokens: 1`, on a bug-triage agent with simulated pauses whose accuracy held within run-to-run noise.

**The request's fields.** Forced tool choice, structured outputs, and `thinking.type: "enabled"` each cause a `max_tokens: 0` request to be rejected. Those workloads buy the 1-hour duration in place of warming. Fable 5.1 and Fable 5.2 running their default adaptive thinking are unaffected.

**The shape of the gaps.** Two patterns call for the plain 5-minute default on any model. In the first, turns land seconds apart, where the default came in about 19% under the 1-hour setting on Sonnet 5.5 and about 15% to 18% under it on Opus 5.5. In the second, about 60% or more of the pauses over 5 minutes also outlast an hour. Both durations expire across such a gap, and the 1-hour setting then re-writes the prefix at its higher price.